The honest-limits file of binder-gauntlet, a de novo miniprotein binder design skill in Anthropic's life-sciences repository, cites published calibration on structure-prediction confidence filters. Its wording is: "Published calibration says confidence filters of this kind raise wet-lab hit rates (roughly an order of magnitude over physics-only filtering) and do not predict affinity or rank binders by strength." The figure is attributed to published calibration and concerns hit rates only.